**Q: We set `cacheScope: "private"` on everything our MCP server returns. That means we can skip permission checks on individual tools and resources, correct?**

No, the checks remain mandatory. The Model Context Protocol (MCP) 2026-07-28 specification says server implementors MUST apply appropriate per-primitive access controls and MUST NOT rely on `cacheScope` alone to prevent unauthorized access to primitives such as tools, prompts, and resources.

`cacheScope` is a caching hint that controls who may cache a response. A value of `"private"` tells caches that the response may be reused only within the same authorization context and MUST NOT be shared across contexts, such as different access tokens. Deciding whether a given caller may access a given tool or resource is still your server's job.